**Q: Was there any real-world case behind the MCP change on validation errors, or was "blind retrying" just theoretical?**

SEP-1303, the Final Model Context Protocol (MCP) proposal created 2025-08-05, cited Cursor as its example. When a user gave only a day and month, or a relative date, Cursor typically sent dates in 2024 to a flight booking tool that required future dates. It then repeated the same `tools/call` request 3 times, with no information about why the call was failing.

The rejection came back as a Protocol Error, a JSON-RPC error that the MCP client catches before the model sees it. The proposal used this to argue for Tool Execution Errors, which reach the model. The observation dates from the 2025-08-05 proposal, which is preserved as a historical record and does not describe Cursor's present behavior.